**Tool output that the model never sees**

A large tool result, such as hundreds of expense records, can travel through the Claude API without being shown to the model. This happens when the call came from code: the result of a call whose caller type is `code_execution_20250825` goes only to the code execution container. Output from a `direct` call, one the model made itself, does reach the model. In both cases the application submits the result the same way, through the API. The Claude Cookbook (November 24, 2025) describes this routing for Programmatic Tool Calling (PTC), which uses the beta messages API.